Marcus, a freelance web developer, has hours of context in a Claude Code conversation that now refuses to move. He tried `/compact` and reopened it with `--resume`, and both returned the same message:

```text
API Error: 400 ... tool_use.name: String should have at most 200 characters
```

A tool call in the history has a name longer than the 200 characters the API accepts. Before v2.1.281, Claude Code left that name in the history, so the API rejected every request that re-sent the conversation. `/compact` and `--resume` both re-send it, which is why neither helped.

Marcus doesn't need to abandon the work. He updates from his shell:

```bash
claude update
```

Then he resumes the conversation. The updated version repairs the overlong name when it loads the transcript, cutting it to 200 characters, so the stuck conversation works again.